# Briefing: Dates, Reviews and Deal Feedback in Competitive Work

**Subject:** how the competitive-brief skill in Anthropic's marketing plugin (repository anthropics/knowledge-work-plugins) keeps its briefs and battlecards dated and grounded. A battlecard is the skill's one-page competitor reference for sales and marketing teams.

**Dating the work.** The skill tells Claude to note the research date on a clearly formatted, full brief so that the user can judge the freshness of the data. A battlecard carries a date too: its header shows the last updated date, along with the competitor's name and logo and, if tracked, the competitive win rate. The Quick Overview lists key recent developments, next to a one-sentence description of what the competitor does, its target customer and a pricing model summary.

**Using customer reviews.** Reviews feed two battlecard sections. Strengths, marked "Be Honest", takes from them what customers like, and adds where the competitor genuinely competes well and which features or capabilities it leads on. Weaknesses takes consistent complaints from reviews and also covers technical limitations, gaps in the offering and areas of reported dissatisfaction.

**Learning from deals.** The Win/Loss Themes section captures why deals are commonly won against the competitor, why they are commonly lost to it, and what kinds of prospects lean toward the competitor or toward you.

**Keeping the card current.** The skill's maintenance guidance sets a quarterly review and update as the minimum and calls for an immediate update after major competitor announcements. It also says to fold in the sales team's win/loss feedback and to track which objection-handling responses work best.